**Getting a user's saved setting into a Claude Code plugin hook**

Suppose a plugin prompts for `api_token` through `userConfig` and a hook needs that value. Writing `${user_config.api_token}` in a shell-form command makes the hook fail with an error. The hook can instead read `$CLAUDE_PLUGIN_OPTION_API_TOKEN`, which Claude Code exports to hook processes following the pattern `CLAUDE_PLUGIN_OPTION_<KEY>`. Alternatively, rewrite the hook in exec form and place the `${user_config.api_token}` reference in its `args`, a field where the substitution is allowed.